**We're weighing whether to move some production closer to home, and tariffs are part of the debate. Am I right that Optilogic, used with Claude, can model that sort of thing?**

Yes, going by Optilogic's listing in the Claude Marketplace. Three of the capabilities that it names apply to your question. Optilogic says it can model the impact of tariff scenarios. It also says it can design and compare network strategy across sourcing, manufacturing, distribution and nearshoring scenarios, where nearshoring means moving production or supply closer to the market that it serves. More generally, the listing says it can run what-if scenario analysis on network design and sourcing models. A nearshoring option and a tariff change are both among the scenario types that Optilogic describes handling.